Venture funds and fund administrators that manage bills, approvals and allocations across several funds and entities are the audience for a finance operations platform called Ceviche. For users who want to ask Claude about those records, the Claude marketplace carries a Ceviche plugin. It answers questions about a fund's bills, approvals and allocations on a read-only basis.